Marisa runs a small ceramics shop and handles its newsletter herself. Her email work is scattered: she has to track who agreed to hear from her, group customers, write campaigns, test them, and check whether messages reach inboxes. She uses Brevo and wants one add-on for Claude that spans these jobs.

The Claude marketplace lists a plugin called Brevo Skills – Automations.app, which bundles 12 Brevo skills. According to its listing, they cover contact consent, segments, email campaigns, automation, double opt-in, transactional email, testing, reporting and deliverability. That range matches Marisa's scattered list, from consent at the start to deliverability at the end. To get it, she opens https://claude.com/marketplace/plugins/brevo-skills-automations-app and selects "Add to Claude." Among the included skills are `brevo-campaign-drafts` for writing a newsletter and `brevo-ab-testing` for designing tests.